**We're seeing a 403 with `environment_create_disabled` from the Claude platform. Am I right that the environments we already have are still usable?**

You're right. In the beta Environments API, `environment_create_disabled` (HTTP status 403) means Anthropic has turned off creating environments for your organization, and existing environments still work.

A companion error, `environment_update_disabled`, also uses HTTP status 403. It means Anthropic has turned off updating environments for the organization. Existing environments still work as they are in that case too. The two codes differ in which action has been switched off: creation for the first, updates for the second.